**Half our laptops only have 8 GB of RAM. Will Claude Desktop on 3P even work on them, or do we need to ask for upgrades?**

They meet the minimum, but tasks may be slow. Claude Desktop on third-party (3P) asks for at least 8 GB of memory and recommends 16 GB, and those figures are identical on macOS, Windows and Linux (beta). The reason is the virtual machine that the app runs on the device for tasks, the mode in which Claude works with local files and tools. That virtual machine takes up to 4 GB while it is running. On a laptop with 8 GB or less it can still start, yet tasks can run slowly, so 16 GB is the figure to request.